A museum's digital team is building a spreadsheet that maps each kind of Claude network activity to the setting that governs it. The first draft credits the host allow and block rules for every row.

Several rows need correcting. Those rules are Claude Tag domain entries (Claude Tag API, beta, Claude Enterprise organizations only), and they apply only to requests through Agent Proxy. In an environment that Anthropic hosts, these requests are decided elsewhere:

- **Pages that Claude opens with its fetch tool:** the environment's network access setting.
- **Plain HTTP requests and some package installs:** that same network access setting.
- **GitHub API requests and Git operations:** the repositories that Claude can use.
- **Web search:** no network setting at all, because the search runs on Anthropic's servers.

Adding an allow or block entry changes none of these four rows.